An on-call runbook for a utility company's meter-reading assistant has a blank entry: what to do when Claude's reply doesn't fit the required JSON shape. With structured outputs on models later than Claude 5.5, the stop reason `schema_enforcement_failed` can mark that rare reply. The entry needs four steps, in order:

1. Discard the response. Run none of its tool calls, and keep it out of the conversation history.
2. Send the request again from your own code. It is valid and can succeed, but server tools might have run already and can run again. On a message thread, use a new create request.
3. After a second failure, check that the prompt and the schema ask for the same keys and values.
4. If they agree, log the request or send it to a person instead of dropping it.